An insurance-quote comparison site wants to start testing this week and let procurement sort out pricing next month. The company already holds an Amazon Bedrock private offer, and the engineers assume any discount will be credited back to the test traffic once the paperwork is done.

On Claude Platform on AWS, it won't be. A private-offer discount starts when the offer is accepted, and it cannot be applied retroactively to usage incurred before that moment. A month of load tests run ahead of acceptance would be billed without the discount.

The order should be reversed. Because the company has an existing Amazon Bedrock private offer, it should contact its Anthropic or AWS account representative before signing up for Claude Platform on AWS. That step is what lets the discount apply from the very first request the quote site sends.